Between the submission of a prompt and the moment Claude processes it, Claude Code can run a user-defined hook automatically. The same point is reached on turns that Claude Code begins by itself, so a handler placed there should not assume that every firing came from a person. The hook event for this moment is `UserPromptSubmit`, one of the events that follow a per-turn cadence.